To offer a Claude-powered solution to enterprise customers rather than purchase one, a company applies as a partner. That application is how sellers seek a place on the Claude Marketplace. It is distinct from the buyer's step, which is to contact an Anthropic account team about spending part of an existing Anthropic commitment.